**`user-profiles-` betas out, `platform-efs-attestation-2026-11-05` in**

The `user-profiles-` betas and the `platform-efs-attestation-2026-11-05` beta affect different parts of a user profile when a platform checks Enterprise Frontier Safeguards (EFS). Some betas with the `user-profiles-` prefix leave out `programs`, which contains the EFS status, so retrieve the individual profile without any of them to read that status. The attestation beta has to be included to confirm an eligibility mark, since `policy_attestations` might be empty without it.